# How to limit Claude Tag in a channel shared across Enterprise Grid workspaces

When a channel spans several workspaces in your Slack Enterprise Grid, the usual local controls aren't dependable. Don't count on a workspace's enable switch, a channel's enable switch, or a blocked channel pattern to stop Claude Tag for everyone in that channel. Pick one of these three controls.

## Limit Claude to people in your Claude organization

As an Owner, go to **Claude's access > Channels > Slack**, open the **Advanced** tab, and turn on the toggle under **Access**. It is labeled **Restrict to roles with Claude Tag access** on the Enterprise plan and **Restrict to your organization** on the Team plan. The restriction checks each sender's Claude account or role, whichever workspace they post from. Members of your own paired workspaces (those connected to your Claude organization) who lack the account or role lose access too.

## Take Claude out of one channel

Run this in the channel:

```text
/remove @Claude
```

It affects that channel alone, and a member can add Claude back.

## Stop new conversations in these channels

1. Go to **Claude's access > Channels > Slack**.
2. Turn off the enable switch at the top of the **General** tab.

Claude then leaves new mentions from any workspace unanswered, even where a workspace's or channel's own switch is on. Two side effects matter. Threads Claude has already joined, and routines, can keep running. The switch also stops Claude in your other channels, apart from workspaces and channels whose own switch is on.